Workspaces with no customer link are a routing hazard under Enterprise Frontier Safeguards (EFS) on Claude Platform. When a company serves a customer who holds their own Amazon S3 or Google Cloud Storage bucket, an unlinked workspace doesn't turn that customer's requests away. It accepts them and applies its own key, its own bucket and its own retention settings to the customer's data. For that reason, the company sends all of the customer's traffic through the workspace that is linked to their user profile.